Which branch is current, what has changed without being committed, and what the recent commits were are all visible to Claude Code. So are the files in the working directory and the subdirectories below it, while access to files outside that tree depends on the permission mode. Claude Code obtains this view of the project and its git state when a user runs `claude` in the directory.